Resources and deployments are the two levels of the hierarchy that Claude in Microsoft Foundry is organized around. A Foundry resource carries the security and billing configuration. A deployment is an instance of a Claude model, and it is what your API requests actually call. Setup follows that order: the resource comes first, and one or more Claude deployments are then created inside it.